One call per middleware, chained together, is the registration style in two Anthropic SDKs; one call with several arguments is the style in a third. All three apply at client creation, and middleware means code that intercepts the SDK's requests and responses. With two middleware named `first` and `second`, Go uses the multi-argument style, `option.WithMiddleware(first, second)`. The chained style belongs to Rust and Java:

```text
Rust: .middleware(first).middleware(second)
Java: .addInterceptor(first).addInterceptor(second)
```